Anthropic's commitment to cyberdefense, set out on its cybersecurity solutions page, starts from a view about pace: frontier AI capabilities are advancing faster than any single team can respond to. Anthropic pairs this with a statement that the work is shared. It names five groups that all have a role to play: developers, vendors, researchers, open-source maintainers, and public-sector defenders.